**One person's huge test run ate all the memory on our Claude Code self-hosted runner, and somebody else's session died. How do we stop that?**

Run every runner at `--capacity 1`, so it handles one session at a time, and give each runner its own memory limit equal to one session's memory. When a container or systemd unit reaches its limit, the kernel kills processes inside that container or unit only.

What you saw is possible whenever `--capacity` is above one. All sessions on that runner sit under a single limit, and the kernel doesn't pick its victims by session, so one session's memory use can take down the rest. Claude Code self-hosted environments are in public beta on Team and Enterprise plans.